A support lead at an online language school keeps getting tickets from students whose lessons won't load. Several of them mention old laptops, and he needs to know which browser versions the school's video classroom can be expected to run on.

The classroom is built on the Zoom Video SDK for web. According to the Video SDK web troubleshooting guide in the Zoom plugin for Claude, a partner-built plugin in the anthropics/knowledge-work-plugins repository, the supported browsers are Chrome 80+, Firefox 75+ and Safari 14+.

Browser compatibility is the sixth and last item on that guide's quick diagnostic checklist. The support lead can ask each student for the browser name and version, then compare: Chrome needs to be version 80 or later, Firefox 75 or later, and Safari 14 or later.